**Q: I assumed the litigation-legal plugin logs every subpoena as a fresh inbound item, even in cases where we're one of the litigants. Is that how it works?**

No. The subpoena-triage skill in Anthropic's litigation-legal plugin handles a party subpoena, where the company is itself a party to the litigation, as discovery and not as an inbound item. Such a subpoena should map to a matter that already exists. The skill tells Claude to verify whether the case caption matches a matter in `_log.yaml`, the plugin's matter log. If it does, the subpoena is routed to that matter's workflow, and the triage itself is only informational.